# When a Tunnels API call is not accepted: what to check

Work through these checks when requests to manage MCP tunnels on Claude Platform do not go through.

**Has access been granted, and is this the right product?**
MCP tunnels on Claude Platform are in research preview, and you request access before trying them. A tunnel in Claude Enterprise is a separate case with its own documentation and its own tunnel credentials. The token and headers below do not apply to it.

**Is the credential an Admin API key?**
No MCP tunnels endpoint accepts one. The request needs an access token obtained through Workload Identity Federation (WIF), and the token must carry the `workspace:manage_tunnels` scope.

**Are all three headers present?**
Each request to `/v1/tunnels` sends them all, with the WIF-exchanged token as the bearer value:

```http
Authorization: Bearer <token>
anthropic-version: 2026-10-21
anthropic-beta: mcp-tunnels-2026-06-22
```

**Was a migration left half done?**
Older tooling may target the previous Admin API surface. That surface carries a deprecation notice and continues to work during a migration window. Moving off it involves three changes, so compare the client against each row:

| Item | Previous | Current |
| --- | --- | --- |
| Path | `/v1/organizations/tunnels` | `/v1/tunnels` |
| Beta header | `mcp-tunnels-2026-05-19` | `mcp-tunnels-2026-06-22` |
| Token scope | `org:manage_tunnels` | `workspace:manage_tunnels` |

The scope is a property of the WIF token, so a client whose path and beta header have been edited still needs a token issued with `workspace:manage_tunnels`.